**Posting a "view this run" link to our team chat: how do I build it?** Each time our C# service starts a Claude Managed Agents session, I'd love to share a link. Some of our API keys live in a separate workspace, if that matters.

It matters for one path segment. The trace link for a session has the form `https://platform.claude.com/workspaces/default/agents/sessions/{session.ID}`. The word `default` is correct when the API key belongs to the Default workspace; for a key in any other workspace, put that workspace's ID there:

```csharp
var workspace = "default"; // or your workspace ID
Console.WriteLine($"Trace: https://platform.claude.com/workspaces/{workspace}/agents/sessions/{session.ID}");
```

`session` is the object returned by the beta method `client.Beta.Sessions.Create`.